**Study notes: four Zoom resources, organized by action**

The granular OAuth scopes reference in the Zoom plugin for Claude, found in Anthropic's knowledge-work-plugins repository, assigns scope strings to Zoom API endpoints. In the scopes below, the second part names the action: `write`, `read`, `update` or `delete`. These notes follow each action across IM directory groups, legal hold matters and shared spaces in Team Chat, and across whiteboards.

**Creating.** A group is created with `contact_group:write:group` and a shared space with `team_chat:write:shared_space`. A legal hold matter is added with `team_chat:write:legal_hold_matter:admin`, and a whiteboard is created with `whiteboard:write:whiteboard`.

**Reading one item.** The scopes are `contact_group:read:group`, `team_chat:read:shared_space` and `whiteboard:read:whiteboard`.

**Listing.** The names add `list_` and a plural: `contact_group:read:list_groups`, `team_chat:read:list_shared_spaces`, `team_chat:read:list_legal_hold_matters:admin` and `whiteboard:read:list_whiteboards`.

**Updating.** Groups use `contact_group:update:group`, shared space settings use `team_chat:update:shared_space`, and matters use `team_chat:update:legal_hold_matter:admin`. A whiteboard's basic information uses `whiteboard:update:whiteboard:admin`. Transferring a shared space's ownership has its own scope, `team_chat:update:shared_space_owner`.

**Deleting.** The four scopes are `contact_group:delete:group`, `team_chat:delete:shared_space`, `team_chat:delete:legal_hold_matter:admin` and `whiteboard:delete:whiteboard`.

**Suffix rules.** Each resource differs:

- Group scopes always take `:admin` or `:master`, as in `contact_group:write:group:admin`.
- The shared space scopes above are listed both plain and with `:admin`.
- Every Legal Hold endpoint is listed only with `:admin`.
- Whiteboard get, list and delete have both forms, while create is listed only plain and update only with `:admin`.